**Keeping a coordinator in step with its researcher**

On a market-research product, an engineer edits the researcher agent's prompt every week, then changes a version number by hand in the coordinator agent's Terraform configuration. Some weeks the second edit gets forgotten.

The Anthropic Terraform provider makes that step unnecessary. The coordinator lists the agents it can delegate to in `subagents.enabled.predefined_agents`. If an entry references the researcher resource's `version` attribute, it tracks that agent: an apply that changes the researcher publishes a new version and also updates the list.

```hcl
predefined_agents = [
  { agent = { id = anthropic_beta_agent.researcher.id, version = anthropic_beta_agent.researcher.version } },
]
```

The opposite choice is a literal `version` in the entry, which stays pinned to that version however often the researcher changes. That suits a helper whose current version the team has tested and wants to hold. Entries in `workflows.enabled.predefined_agents` follow the same rules.